In most Claude Console organizations, Claude Code usage draws on the organization's overall API rate limits, because traffic in the "Claude Code" workspace is counted toward them. An administrator who wants to limit that workspace's share opens the Rate limits page in the Console and sets a rate limit for the "Claude Code" workspace, which is the one created automatically for Claude Code authentication and usage.